**Should my app send my `sk-ant-...` key when it calls my self-hosted Claude Managed Agents server? That's the only Anthropic key I know of.**

No. The Docker Compose stack involves two separate keys, both stored in `.env`. `ANTHROPIC_API_KEY` there holds your Claude API key, created in the Claude Console, and the server uses it for its model calls. `CMA_SERVER__API_KEY` is the server API key, generated during setup, and it is the one your applications send to the self-hosted server.

One naming overlap trips people up. In the terminal where you run the `ant` CLI, the variable `ANTHROPIC_API_KEY` is set to the server API key:

```bash
export ANTHROPIC_BASE_URL=http://127.0.0.1:8400
export ANTHROPIC_API_KEY=$(grep '^CMA_SERVER__API_KEY=' .env | cut -d= -f2)
```